A sales rep at a small software company keeps hearing the same minor request from customers. She posts it in Slack, where it either gets overlooked or lands in a tracker behind a long queue. She can't write code herself.

"The Claude Tag guide for startups" (Michael Segner and Jacqueline Wibowo, November 13, 2026) calls the answer "Thread to PR." Claude Tag is Claude added to a Slack channel, where a team assigns and steers tasks together. The guide says small requests otherwise get overlooked in Slack or end up in Linear or Jira, prioritized against hundreds of other tickets.

With Claude Tag, anyone can draft the pull request (PR), technical or not. The rep surfaces the idea in a thread. Product, engineering and GTM give live feedback in that same place, and Claude turns the thread into a draft PR that reflects everyone's input.